**Worked example: stopping a Claude batch that was sent with the wrong prompt (Java SDK)**

A developer submits a set of product-description requests through Claude's Message Batches API, which processes Messages API requests asynchronously at 50% of standard prices. A few minutes later she notices that the prompt template had a typo in every request. Her submission script has already exited, and she did not save the batch ID.

*Step 1: recover the ID.* The Claude Java SDK lists batches with `client.messages().batches().list()`. The listing is paginated, and calling `.autoPager()` on the result walks through the batches across pages, so she does not write any paging logic herself.

```java
client.messages().batches().list().autoPager().forEach(b -> System.out.println(b.id()));
```

*Step 2: cancel.* The `cancel` method needs the batch ID and hands back a `MessageBatch` object that describes the batch. In code that still holds the original object, the argument is `batch.id()`. Here she copies the ID from the listing into a variable named `batchId`.

```java
import com.anthropic.models.messages.batches.MessageBatch;

MessageBatch canceled = client.messages().batches().cancel(batchId);
System.out.println(canceled.processingStatus()); // canceling
```

*Step 3: read the output correctly.* The printed status is `canceling`. She had expected the word "canceled", but that word belongs to individual results: when results are read through `resultsStreaming`, each response's `result()` offers `succeeded()`, `errored()`, `canceled()` and `expired()`. Results arrive in any order, so she matches them to her products by `customId()` and never by position.

One detail matters if she later tests the status in code. `processingStatus()` returns a class and not a Java enum, so comparisons use `equals`, as in `batch.processingStatus().equals(MessageBatch.ProcessingStatus.ENDED)`.